**Q: Quick rundown, please: what works and what doesn't with `vertex` as the inference provider for self-hosted Claude Managed Agents?**

With `inference.provider` set to `vertex`:

- `web_search` is supported once you turn on web tools.
- Async tools are supported.
- `web_fetch` is not supported.
- Fast mode, which an agent requests by setting `speed` to `"fast"`, is not available at all.

The `web_fetch` gap is easy to miss because nothing reports it. An agent that lists the tool runs without it, you get no error, and the agent's definition still shows it. If those agents need to fetch pages, give them a custom tool or an MCP server for that job. Support can also vary by model and region, so check the provider's documentation too.